"Is it only for looking things up, or does it deal with individual entries too?" asks an operations coordinator who maintains entries in NetSuite every day. The answer is in the tool list of the NetSuite listing in the Claude marketplace, which connects Claude to NetSuite data. Four of its 17 tools have "Record" in their names:

```
ns_createRecord
ns_getRecord
ns_updateRecord
ns_getRecordTypeMetadata
```

The verbs in these names are create, get and update. `ns_createRecord` and `ns_updateRecord` carry the two verbs beyond retrieval, while `ns_getRecord` and `ns_getRecordTypeMetadata` both start with "get", the second naming record type metadata. The listing gives the tool names without describing their parameters, so the coordinator can learn from it which record tools exist but not which fields they take.